When `availableModels`, Claude Code's model allowlist, blocks the main session model and the selection stays blocked, the result depends on where the model was set:

* `/model`: the switch is rejected with an error.
* `--model` flag, `ANTHROPIC_MODEL`, or the `model` setting: the value is replaced at startup, a warning names the requested and substituted models, and the session starts on the default model.
* `ANTHROPIC_DEFAULT_MODEL`: the variable is ignored.